**How close am I to being throttled?**

*Beginner question! I'm sending a long list of test prompts to Claude using the OpenAI library, and I'd like to slow down before I run out of allowance. Does the response tell me how much is left?*

It does, in two response headers. Anthropic's OpenAI SDK compatibility layer, which lets an OpenAI client talk to the Claude API, fully supports `x-ratelimit-remaining-requests` and `x-ratelimit-remaining-tokens`. The first reports your remaining request capacity, and the second reports your remaining token capacity. Check them after each call and pause your loop when either runs low. These calls count against Anthropic's standard rate limits for the `/v1/messages` endpoint.